**What changes in the steps when the old tunnel CA was revoked beforehand?**

*An Owner revoked the CA on our Helm-based Claude Enterprise MCP tunnel before any replacement existed. Which steps do I drop or add?*

Follow the normal procedure for whatever you supplied at deployment, with three adjustments:

- If a connect token leaked, deploy the new token before anything else, as the guidance on responding to a leaked token describes.
- Leave out the step that revokes the old certificate authority (CA), since that's already done.
- If the procedure uses a setup token, keep the cleanup: have an Owner revoke the token and, on Helm, delete the `tunnel-setup` Secret.

Requests fail on any install that still uses a revoked CA until you replace it or an Owner adds it again.